Working on PDFs from a shell rather than from Python calls for command-line programs. Text can be pulled out with pdftotext and images with pdfimages, two utilities from poppler-utils. Merging, splitting, rotating and password removal are handled by qpdf, while pdftk offers merging, splitting and rotating when it happens to be available. These four tools are the ones documented for Claude in `skills/pdf/SKILL.md`, the pdf skill in Anthropic's anthropics/skills repository on GitHub.